**Deleting an RBAC group via the Claude API: which call, and any limits?**

Send a DELETE request to the group's path in the beta organization endpoints:

```
DELETE /v1/organizations/rbac_groups/{rbac_group_id}
```

That request deletes the RBAC Group identified by `{rbac_group_id}`. One limit applies to groups provisioned by an identity provider, which have source type `"scim"`: they cannot be deleted via the API while a directory is connected. The connected-directory condition is part of the deletion rule specifically. The rules for updating a `"scim"` group or changing its membership simply say that the API cannot do so, without that condition attached.